Organizations that have enabled HIPAA are among those that cannot use Anthropic's Claude app on Apple Watch. Anthropic names them as one case of a wider limit, saying that the app "isn't available to some organizations." Apart from that restriction, coverage extends to every Claude plan, from Free, Pro, Max and Ultra to Team and Enterprise. These terms apply to Claude for Apple Watch.